An offboarding checklist at a market-research agency covers laptops, badges and accounts. This month's leaver is the administrator who created the secrets that link claude.ai to the private survey-results server, and a colleague suggests simply letting those secrets lapse with her account.

They won't lapse that way. In a Claude Enterprise MCP tunnel, which connects a private Model Context Protocol (MCP) server as a custom connector, a token stays valid when the person who created or deployed it leaves. The checklist needs three more lines:

- Replace each connect token she handled, the token that `tunnel-client` uses to connect to Anthropic.
- Have an Owner revoke a setup token, the token that adds a certificate authority (CA) to the tunnel.
- After that, check the tunnel's CAs.

Separately, tunnel tokens and certificates do expire, so the agency should track those expiry dates.